**I registered an app in Entra ID so people can sign in to Azure AI Foundry from Claude Desktop with a device code. Where does the app's ID go, and does the registration need anything special?**

Put the registration's application (client) ID in `inferenceFoundryClientId`, a string key in the managed configuration of Claude Desktop on 3P. The app labels it "Entra ID client ID", and it has been available since version 1.9255.0. Device-code sign-in, where the user enters a displayed code at microsoft.com/devicelogin, requires the registration to allow public client flows, so enable **Allow public client flows** on it. If a bootstrap server delivers the client ID, the value by default waits for user approval, unless machine-scoped device management set that server's address.